**Q: Counting setup work for a project plan: is it one MCP tunnel for the whole company, or more?**

Count by product. An MCP tunnel, which gives Claude a path to a private Model Context Protocol (MCP) server, is set up for the product where the server will be used: Claude Platform or Claude Enterprise. If the server is needed in only one of them, get access and set up the tunnel there. If it's needed in both, plan for two access steps and two tunnels.

For Claude Platform (apps and agents on the Messages API or Managed Agents), request access to the research preview. For Claude Enterprise (members working in claude.ai), ask your Anthropic account team.